Bare numbers are hard to remember, and the developer of a Claude-powered wedding-speech drafter keeps forgetting which test run asked for fewer clichés. She is tempted to rename the run's folder from `v3` to something readable.

That rename would remove the run from the report. The eval report builder in the claude-api skill recognizes only directories named `baseline` or `v<N>` and silently skips the rest. The readable name goes in `change.md`, the file in each non-baseline variant directory that records what changed and why. Its first line that is not a heading becomes the variant's one-line description.

```markdown
# v3
Fewer clichés: prompt now bans stock phrases

Drafts kept reusing the same openings, so the system prompt lists phrases to avoid.
```

Here the report describes `v3` as "Fewer clichés: prompt now bans stock phrases", and the directory keeps its name.